A systems integrator setting up a Zoom app for a nonprofit has reached the step where permissions are chosen. The app will send thank-you notes to donors and save some unsent messages for review, and he needs to know which permissions cover that.

These permissions are OAuth scopes. The Zoom Mail reference in the partner-built Zoom plugin for Claude, part of Anthropic's knowledge-work-plugins repository, lists four for Zoom Mail integration. The scope `mail:read` reads mailbox data. The scope `mail:write` sends emails and creates drafts. The scope `mail:read:admin` gives admin read access, and `mail:write:admin` gives admin write access.

Sending thank-you notes and saving drafts both fall under `mail:write`. If the app also needs to read mailbox data, he adds `mail:read`. The two scopes ending in `:admin` are the ones for admin-level reading and writing.